**Q: `prevent_destroy` in Anthropic's bucket file is getting in my way. Strip it out?**

Leave it in. `customer-bucket-setup-gcs.tf` is the Terraform file from the Claude Console that creates the Google Cloud bucket, key, custom roles and grants for customer-owned storage in Enterprise Frontier Safeguards (beta). Three Terraform actions are off limits with it:

1. Removing `prevent_destroy` from the file.
2. Running `terraform taint` on a grant.
3. Running `terraform apply -replace=...` on a grant.

The reason is the same one that covers all of the file's resources: a change to what it created can lose data or end Anthropic's access to your bucket.